**What is still captured while the Compliance API is off**

Access Transparency events keep being captured during a period when an organization's Compliance API is off, and they appear in the Compliance API activity feed once it has been turned back on. Apart from that exception, capture of organization activity events ends along with the Compliance API itself. In the Claude API, this off state is reached through Update Compliance Settings, `POST /v1/organizations/compliance_settings`, with `state` set to `disabled`, provided that the request is not rejected because a feature of the organization needs the Compliance API.